A reliability engineer has been getting good results investigating outages with a coding agent on her own machine. She now wants the whole on-call rotation to have the same help, and asks how a local habit becomes a service.

Ramp took that path with On-call Assistant, which has always run on Claude Code. Staff Software Engineer Austin Ray, in Anthropic's Office Hours interview with Boris Cherny, described it as essentially an AI SRE (site reliability engineer) that root-causes incidents and puts up PRs with fixes. Ray laid out the order of work. Ramp took what worked really well locally and proved it out there, building up the skills, MCPs and prompts that make the agent run well on incidents. It then packaged the result and had it run in a container with safeguards and guardrails.